**We're planning to start lots of short Claude Managed Agents sessions, all against the same GitHub repo. Will every one of them start as slowly as the first?**

Later sessions start faster. Claude Managed Agents (beta) caches GitHub repositories, so once a session has mounted a repository into its sandbox, future sessions using that same repository benefit from the cache at startup.

You still list the repository in each new session, as a `github_repository` entry in `resources` when calling `client.beta.sessions.create` in Python. The speedup applies when that entry points to a repository used before. For example, repeated code review sessions on `https://github.com/org/repo` get going more quickly after the first.